For a security audit trail of Claude Code configuration changes, have a script run whenever a configuration file is modified during a session, and leave out the matcher so that it isn't filtered to one source. The event to attach it to is `ConfigChange`:

```json
{"hooks": {"ConfigChange": [{"hooks": [{"type": "command", "command": "${CLAUDE_PROJECT_DIR}/.claude/hooks/audit-config-change.sh", "args": []}]}]}}
```

Expect the trail to miss whatever bypasses this event. Updates to server-managed settings are one such case, and a rule saved with `/permissions` is another in the session that saved it.